**Matching a custom tool result to its call in Managed Agents**

To tie a result to the custom tool call that asked for it, a Python client of Claude Managed Agents (under `client.beta.sessions`) reuses the ID of the requesting event. When an `agent.custom_tool_use` event arrives, its `id` looks like `sevt_abc123`. That value goes into the `custom_tool_use_id` field of the `user.custom_tool_result` reply. The tool's output travels beside it as a list of blocks shaped like `{"type": "text", "text": ...}`, and that list is the `content` field.